**I teach third grade, and standards language is pretty dense. I assume Claude rewrites the standard in plain words when the k12-check-for-understanding skill summarizes a math check?**

It doesn't, at least not in the `Standard` row. The skill's math reference, in Anthropic's k12-teacher-skills repository, instructs Claude to fill that row of the meta block (the labeled rows describing the check) with the verbatim statement retrieved in Step 2 of the skill, never paraphrased, together with the standard's code.

Plain wording belongs in the items. The same file notes that standard wording is written for adults, so the meta block quotes it exactly for the teacher while each item says the same idea in the students' words, for example *find* instead of *determine*.